Stopping compute charges without losing data does not require destroying the stack. It is enough to scale the ECS service that runs the Claude Code Agent's container down to zero, filling in the cluster and service names:

```bash
aws ecs update-service \
  --cluster <ClusterName> \
  --service <ServiceName> \
  --desired-count 0
```

The infrastructure README of riv2025-long-horizon-coding-agent-demo, an archived Anthropic repository, calls this "Temporary Cleanup (keep data)" and sets it apart from the full cleanup, which deletes all data.